**Fixable `4xx` errors from `auth.claude.com`**

In a Linked billing token refresh (Claude Platform OAuth, beta), a `4xx` other than `429` or `invalid_grant` revokes nothing. Fix the cause and resend.

| Error | Cause |
| --- | --- |
| `unauthorized_client` | Usually named in `error_description`, such as a missing default workspace or `offline_access` no longer on the app |
| `invalid_client` | The client assertion (the JWT that authenticates your app) failed |
| `invalid_scope` | The request sent `scope`, or the app lost `billing:attribution` |
| Others, such as `invalid_request` | The request needs correcting |

Resending can't clear an `unauthorized_client` caused by a changed or archived operator service account.